Content blocks of type `:tool_use` hold the parsed tool input after streaming in the Claude API Ruby SDK. For a stream created by `client.messages.stream` with `tools:`, `stream.accumulated_message` waits for the end of the stream and returns a message whose `content` includes these blocks. The type is compared against the Ruby symbol `:tool_use`, and `block.input` returns the input already parsed.

```ruby
stream.accumulated_message.content.each do |block|
  puts block.input if block.type == :tool_use
end
```